**I've built agent loops before and I'm picky about my time. How much code does the "How to ship and scale agents with Claude Managed Agents" workshop involve, and what do I walk away with?**

The whole build in this Anthropic workshop fits in six functions. Within them you define an Agent, an Environment and a Session, which are the three core resources of Claude Managed Agents. You also stream events and wire up custom tools. The result is an incident-investigator agent on the Managed Agents platform.

Anthropic says participants leave with three things: a running agent, the mental model for the server-side loop, and a roadmap to production features.